To learn how your MCP server answered a test tool call through a Claude Enterprise MCP tunnel, you first need the log line for the right connector. Among the `request completed` lines from the tunnel's proxy (`mcp-proxy`), look for the one that carries your connector's hostname, which appears in the `request_host` field. The server's response to that request is recorded on the same line, in the field named `status`.